**On my Mac, Cmd+V does nothing useful when I try to paste a screenshot into Claude Code. Does it just not support images?**

Claude Code does see images; the shortcut is the problem. To paste an image from the clipboard, press **Ctrl+V**. That holds on macOS as well, where Cmd+V is the wrong key combination for this.

You can also skip the clipboard and drag the screenshot straight into the terminal. Either way, Claude can look at error dialogs, UI mockups, whiteboard photos and Figma exports. So when something visual breaks, there is no need to type out a description of a red box pointing at roughly line 47. Capture it, paste it into the prompt, and ask "what's wrong here?"